**`--dangerously-skip-permissions` (Claude Code CLI)**

`--dangerously-skip-permissions` skips permission prompts in a Claude Code session. It is equivalent to `--permission-mode bypassPermissions`.

```bash
claude --dangerously-skip-permissions
```

One consequence concerns sessions started with `--bg`, the flag that runs a session as a background agent and returns immediately. For those sessions the mode persists when the supervisor restarts the session, so a restart doesn't bring the skipped prompts back.